**How can I notice when someone edits a Claude Tag Bundle by hand?**

*Read-only mode is enabled, but I hear Bundle edits slip past it. Is there a check that finds them all?*

A comparison helps, though it finds only some of them. Claude Tag read-only mode limits manual changes in claude.ai and Slack while allowing certain changes to Claude Tag Bundles, which give Claude access to things such as repositories. Have your pipeline, the scripts or Terraform configuration that call the Claude Tag API, compare four things on each Bundle with the values it set: repositories, plugins, credentials, and domains. A clean result doesn't prove that no manual Bundle change happened. The Claude Tag API is a beta available to Claude Enterprise organizations only.